Rails Query is a plugin in the Claude marketplace, made by Lewis Buckley. It runs database queries against the database of a Ruby on Rails app, and it does so through the `rails query` command. Two conditions define its scope. The queries are read-only, so they retrieve data without modifying it, and the app has to be on Ruby on Rails 8.2 or later.